The commercial terms on the claude-for-manufacturing intake form are `payment`, `freight`, `packaging` and `liability`. Each is a string recorded as the customer stated it, and each applies to the whole inquiry rather than to a single line. A term the customer never stated is null, which is not the same as an empty string, and it goes in the missing register, the form's list of never-stated fields. When a customer's term clashes with the plant's standard, it is flagged instead of silently accepted.